**Partway through a long Claude API session I need new instructions. Editing the top-level `system` field kills my cache. Workaround?**

Leave the top-level request alone and put the change in a system message inside `messages[]`, after the cached prefix:

```json
{"role": "system", "content": "Answer in French from now on."}
```

The same idea covers three kinds of change: system-prompt content, tool definitions, and `effort`. They are gated separately, so support for one doesn't imply support for another. System-prompt messages need no beta header. Tool changes use `tool_addition` / `tool_removal` blocks behind `mid-conversation-tool-changes-2026-07-01` or `inline-tools-2026-09-15`. Effort changes sit behind `mid-conversation-output-config-2026-07-01`. Model support differs too: Claude Opus 4.8 has the system-prompt and tool forms but isn't among the models with the `effort` form.